**Q: Should I sort out caching before or after comparing Claude models for latency? And if it's clearly faster, does it need quality testing at all?**

Before, and yes. In a measured latency search (a staged comparison of changes on your eval), caching is settled ahead of the sweep over model, effort and thinking. Take one representative request shape, time it cold against cached, and repeat the timing. If you keep caching, it becomes part of the baseline, the setup that every candidate is compared against.

That timing shows seconds only, so caching still has to meet the eval. Where the search itself turned caching on, the first pass includes one baseline without it.